A Mac whose login Keychain is locked, as can happen over SSH, or whose Keychain password no longer matches the account password, may refuse to store Claude Code's credentials. A Console login that creates an API key keeps failing until writes to the Keychain succeed again. Otherwise, Claude Code falls back from the encrypted Keychain it normally uses on macOS and stores the login unencrypted, in `~/.claude/.credentials.json`.